**Worked Example: An Agency Reviews a Restaurant Client's Locations**

Consider an agency whose client is a restaurant brand with several locations. The agency uses Windsor.ai for Local Business, the Claude marketplace plugin built for running the online presence of one local business, or of every location an agency manages, from Claude through Windsor.ai.

**Measuring.** The account manager first asks Claude how each location is doing on Google Business Profile. The plugin can report views on Search and Maps, calls, direction requests, website clicks and bookings. It can also list the search keywords that find each restaurant and show reviews, ratings and reply rates.

**Comparing locations.** Because the client sells food, the manager wants order figures too. The `local-business-insights` skill fits this request, as it reports on local businesses and multi-location brands and includes bookings and food orders per location.

**Looking at one profile.** Suppose one restaurant stands out with a low reply rate and old photos. The relevant skill is now `google-business-profile`, which covers a location's views, clicks, calls, direction requests and search keywords, and also its reviews and ratings, local posts and photos.

**Making changes.** The manager asks for replies to that restaurant's Google reviews, a new local post and corrected holiday hours. All three are within what the plugin does: it answers Google reviews, publishes local posts and keeps hours, holiday hours, services and photos current. Each of these changes is made after the manager approves it.